Claude Opus 5.6 is the current Opus model and the suggested destination for developers who still call Claude Opus 5, which is now a legacy model. Its base price per million tokens (MTok) is $4 for input and $20 for output, below the $5 and $25 that Claude Opus 5 charges. Its reliable knowledge cutoff, the date through which a model's knowledge is most extensive and reliable, is Oct 2026, five months later than the May 2026 cutoff of Claude Opus 5. Claude Opus 5 is still available, so migrating is something to consider rather than a forced change today.